**Two jobs, one repository, no collisions**

Ravi wants to build a login feature in one terminal while Claude Code fixes a bug in another. The last time he tried this in a single folder, both efforts changed the same files.

Claude Code's `--worktree` flag separates them. A git worktree is a separate checkout on its own branch. Ravi starts the first session:

```bash
claude --worktree feature-auth
```

In a second terminal he runs the same command with a different name, which starts an isolated parallel session whose edits don't collide with the first:

```bash
claude --worktree bugfix-login
```

One condition applies: a worktree is created from an existing commit, so the repository needs at least one commit first. In a freshly initialized repository, Ravi has to commit something before using the flag.